**Reviewing a pull request and I don't know OpenTelemetry well. What does this Anthropic Python SDK line do, and does it have side effects?**

```python
client = Anthropic(
    open_telemetry={"tracer_provider": provider, "traces": {"content_mode": "content"}}
)
```

It sets two things. The `tracer_provider` key sends this client's spans to `provider`, a specific tracer provider (the OpenTelemetry object that creates spans and passes them to an exporter). The nested `content_mode` value `"content"` records prompts and responses in those spans, replacing the default `metadata_only`.

The side effect concerns configuration. Setting `open_telemetry` on the client overrides all `ANTHROPIC_OPEN_TELEMETRY*` environment variables. Keys missing from the dictionary use their defaults, so this client has the 0.75 MB content limit and propagation on, whatever the environment says.